Access to `GET /v1/organizations/analytics/usage_report`, the legacy Get Token Usage Over Time endpoint of the Claude API, depends on two conditions. The organization must be on a Claude Enterprise plan, and the API key that makes the call must carry the `read:analytics` scope. When both hold, the endpoint returns the organization's token usage across a date range in minute, hour or day buckets.